When one team accomplishes something with Claude, other teams in the same organization can copy it if the work is turned into a repeatable workflow. Claude Enterprise has a feature that shows how to do this, and it also surfaces both the work a team completes with Claude and the cost of that work. Anthropic calls the feature smart reports and announced its general availability in an article dated October 28, 2026.